A report that puts any question to its owner no longer counts as scheduled, by the reasoning of one skill in Anthropic's Small Business plugin. So when the saved cadence comes around, Claude is told to run the report pack, add the pulse snapshot of the business, and deliver the single briefing, without asking anything, confirming the spec again or offering the schedule again. That instruction for scheduled runs comes from `report-pack`.